Importing external lab data into Data Connect while staying aligned with a team's own standard operating procedures (SOPs) is a task Claude can advise on. So are configuring Rave EDC edit checks, building a derived dataset in Data Connect, and finding out what the latest Clinical Data Studio release included. Questions like these fall under Platform Help in the Medidata connector, which gives Claude Medidata's Knowledge Hub documentation and FAQs and is available to any Medidata platform user.